The final text in the combined prompt of Anthropic's Python insurance chatbot for the Claude API is the list of guardrail rules. Directly before it come the sample dialogues, and before those the three blocks of fixed company, car insurance and electric car insurance information. The description of the assistant as Eva appears nowhere in it, because that role text, `IDENTITY`, is meant for the system prompt. The combined string is `TASK_SPECIFIC_INSTRUCTIONS`:

```python
TASK_SPECIFIC_INSTRUCTIONS = " ".join(
    [STATIC_GREETINGS_AND_GENERAL, STATIC_CAR_INSURANCE,
     STATIC_ELECTRIC_CAR_INSURANCE, EXAMPLES, ADDITIONAL_GUARDRAILS]
)
```